Users at a property management company complain that the Model Context Protocol (MCP) server for maintenance tickets is sometimes slow and sometimes silent. Omar, who looks after it, opens the logs and finds one line saying the process began. He cannot tell what was read, which tool ran or where time went.

An MCP server should record what it is doing as it runs, whichever transport it uses. Five kinds of event are important to log: startup steps, resource access, tool execution, error conditions and performance metrics. Omar adds log points for each. The destination depends on the transport. A local stdio server writes to stderr, which the host application captures, and stays off stdout. A Streamable HTTP server uses server-side log aggregation. OpenTelemetry works for all transports.